**Q: In Zoom RTMS, do I have to wait for the server to tell me about state changes, or can I ask for the current state myself?**

Both mechanisms exist, for the stream and for the session. The server reports changes with message type 8, `STREAM_STATE_UPDATE`, and type 9, `SESSION_STATE_UPDATE`.

A client can also ask. For session state it sends 10 `SESSION_STATE_REQ` and receives 11 `SESSION_STATE_RESP`. For stream state it sends 19 `STREAM_STATE_REQ` and receives 20 `STREAM_STATE_RESP`.

These values come from the `RTMS_MESSAGE_TYPE` enum, as listed in the RTMS reference of the partner-built Zoom plugin for Claude. The stream request pair sits at 19 and 20, well apart from the stream update at 8, while the session messages run together from 9 to 11.